# How far acceptance of the Platform Zero Data Retention terms reaches

Accepting the Platform Zero Data Retention terms is a broad action, and its reach determines what a platform must build beforehand. A platform here is a company that serves Claude to other companies, its end customers, and offers zero data retention (ZDR) to those that are eligible.

The intended end state has two groups on the models that the terms cover. Eligible end customers are served through a workspace with ZDR. End customers who aren't eligible are served through a different workspace with 30-day retention. That second workspace also carries the non-internal requests of any eligible customer that serves Claude to its own customers, since ZDR is available only for internal use.

For a company with Legacy ZDR, acceptance in the Verification Portal gives its workspaces ZDR access to the covered models. Access isn't granted workspace by workspace. Within the organization that serves end customers, it extends to every workspace that lacks 30-day retention, and the Default Workspace is one of them. The workspace for ineligible customers therefore has to exist before their requests reach these models.

On Amazon Bedrock, Claude Models on Google Cloud (Google managed) and Microsoft Foundry, ZDR can span the whole account, project or subscription, and it can start any time after acceptance. Ineligible customers already on the covered models there must be moved before the company accepts, or immediately if it has accepted. Where Anthropic set a later date for a model, that date is the deadline for that model's traffic.

Timing cuts the other way for eligible traffic. On every cloud platform, the account team is contacted before acceptance because they might need to set up access, and eligible traffic stays put until they confirm ZDR is on. Amazon Bedrock might additionally require opting in at AWS after acceptance.